**Decision guide: more organized conversations in Claude.ai**

Projects is a feature of Claude.ai, and its purpose is to streamline a person's workflow with Claude. The intended result has two parts: conversations become more organized, and they become more efficient. The three questions below show whether Projects fits a need and where to learn about it.

*Which product is in use?* Projects belongs to Claude.ai, so it is a candidate for someone who works with Claude there.

*What needs to improve?* A person who describes their conversations with Claude as disorganized or inefficient is describing the problem that Projects addresses. The same holds for a person who asks for a smoother workflow with Claude.

*How much time is there to learn?* Claude Academy has a tutorial named "Intro to Projects" that takes 7 minutes. It is labeled for Claude.ai, and it teaches how Projects can streamline work with Claude.

| Need | Fit |
|---|---|
| Better organized conversations in Claude.ai | Projects |
| More efficient conversations in Claude.ai | Projects |
| A short introduction to the feature | "Intro to Projects" on Claude Academy, 7 minutes |